**`/login` and public gateway endpoints**

`/login` in Claude Code received a gateway change in version 2.1.206, which was released on July 9, 2026. With that release the command supported public gateway endpoints operated by Anthropic. To see whether an installation is recent enough to include the support, run `claude --version` and look for 2.1.206 or later.